# How to Prepare a Contribution Under the k12-teacher-skills CLA

These steps follow the Individual Contributor License Agreement (CLA) v2.2 in the anthropics/k12-teacher-skills GitHub repository, a project that Anthropic, PBC owns and manages.

1. **Sign the agreement.** Anthropic must hold a signed CLA on file from every Contributor, so that the intellectual property license granted with Contributions is clear.

2. **Decide whether the material is a Contribution.** The term covers original authorship, including a modification or addition to an existing work, that you intentionally submit for inclusion in, or documentation of, any product Anthropic owns or manages (the "Work").

3. **Mark anything you mean to exclude.** Submission is not limited to code commits. Electronic, verbal and written communication sent to Anthropic or its representatives all count, including messages on mailing lists, source code control systems and issue trackers managed by or for Anthropic to discuss and improve the Work. To keep a communication out, conspicuously mark it or otherwise designate it in writing as "Not a Contribution."

4. **Check your employer's rights.** In section 4 you represent that you are legally entitled to grant the license. Where an employer has rights to intellectual property you create that includes your Contributions, one of three things must be true: you have permission to contribute on the employer's behalf, the employer has waived those rights for your Contributions to Anthropic, or the employer has executed a separate Corporate CLA with Anthropic.

5. **Confirm originality and disclose restrictions.** Section 5 has you represent that each Contribution is your original creation. Include complete details of any third-party license or other restriction, such as related patents and trademarks, that you personally know of and that is associated with any part of the Contribution. Submissions on behalf of others fall under section 7.